Screenwriters use a continuity checker that keeps a long conversation cached while it looks up scenes with a tool. Its developer sees cache write costs recur whenever old lookups are trimmed, even when only a few hundred tokens were removed.

Tool result clearing (`clear_tool_uses_20250919`), part of the Claude API's context editing beta (header `context-management-2025-06-27`), invalidates cached prompt prefixes when it clears content. The `clear_at_least` option exists to make that trade worthwhile. It sets a minimum number of tokens to clear on each activation, and by default there is no minimum:

```python
context_management={
    "edits": [
        {
            "type": "clear_tool_uses_20250919",
            "trigger": {"type": "input_tokens", "value": 50000},
            "clear_at_least": {"type": "input_tokens", "value": 8000},
        }
    ]
}
```

If the API can't clear at least 8,000 tokens here, the strategy isn't applied at all. When it does clear, a cache write cost follows, and later requests can reuse the newly cached prefix.